**Tool for filling in web forms?**

*Need Claude to open a site, read what's there, fill in a form. Which tool, and how do I run it from code?*

Use the browser use tool. It is the one built for webpages: through it, Claude navigates to pages, reads them, and interacts with them, which covers all three steps you listed.

To run it from code, use the browser toolset class in Anthropic's Python or TypeScript SDK. That class is in beta. You supply the browser and a driver, meaning the code that operates the browser, and a provider's driver is the place to start. The SDK runs the checks you configure, sends each call that passes to the driver, and builds the `tool_result` from the driver's output. The SDK's tool runner can handle the agentic loop.